**Showing a panel next to a Zoom meeting**

When an app should appear in a panel beside the meeting, two Zoom Apps SDK APIs matter most: `shareApp` and `getMeetingContext`. The Zoom plugin's In-Meeting Apps guide, in Anthropic's `knowledge-work-plugins` repository, lists them as the key APIs for the type it calls a sidebar app, one of its five Zoom App types. The guide's meeting timer sample happens to declare exactly this pair as capabilities on `zoomSdk` from `@zoom/appssdk`:

```javascript
await zoomSdk.config({
  capabilities: ['getMeetingContext', 'shareApp']
});
```